The Anthropic API response is a structured result sent to your server when Claude completes generation. It contains three parts. The message is the generated text. Usage is the count of input and output tokens, the chunks of text that Claude reads and writes. The stop reason states why generation ended. Your server receives this response and forwards the generated text to the client application.